A textile designer's agent selects thin pattern swatches on a large display, and its screenshots are shrunk heavily before they reach Claude Opus 4.6 through the `computer_20251124` computer use tool, which is in beta and needs the `computer-use-2025-11-24` header. The scaling code checks out, so the developer wonders whether a different model would aim better.

Model choice does affect click precision. Among models that use `computer_20251124`, Claude Sonnet 4.6 is mechanically more precise at clicking than Claude Opus 4.6, and it holds up better when screenshots need heavy downscaling. Claude Opus 4.7 is another candidate: its click precision is roughly comparable to Claude Sonnet 4.6, and its higher resolution limit (up to 2,576 pixels on the long edge, against 1,568 for earlier models) means captures need less shrinking. All three models support computer use only through this tool version.